**House style for shell scripts that call `ant`**

These rules apply to unattended scripts that use `ant`, Anthropic's command-line client for the Claude API.

**Rule 1: read lists and streams as `jsonl`.** The `yaml` form of list and stream output changes in `ant` 2.17.0, where it becomes one YAML list. A parser written for the earlier form meets a different layout after an upgrade, so scripts pass `--format jsonl`.

**Rule 2: bound a list with `--max-items`.** List endpoints auto-paginate, which means `ant` fetches further pages by itself. `--limit` sets only the size of each page that the server returns. The total number of results is capped by `--max-items`.

```sh
ant beta:agents list --transform '{id,name,model}' --format jsonl --max-items 25
```

**Rule 3: capture single values with `--transform` and `-r` together.** `--transform` runs a GJSON path (a query expression for JSON) over the response. `-r`, long form `--raw-output`, follows jq semantics: a string result is printed without its quotes. `--format` is the third flag that shapes a successful response, and it selects the output format.

```sh
AGENT_ID=$(ant beta:agents create --name "My Agent" --model '{id: claude-sonnet-5-6}' \
  --transform id -r)
```

**Rule 4: decide what a failure should look like.** Error responses have their own pair of flags. `--format-error` does for an error what `--format` does for a success, and `--transform-error` is the matching GJSON filter. A string selected by `--transform-error` loses its quotes under `-r` only on `ant` 2.7.0 or later, so a script that depends on the unquoted text states that minimum version in its header comment.